**Q: We just got our team agent running and I have a list of a dozen things I'd love to throw at it. Where would you begin?**

Hold most of that list for later and give the agent one visible job first. Claude Academy's checklist for a human-agent team's first two weeks calls a morning briefing, shared to the entire team, a great task to start with. It is a single job, and everyone sees the result. Don't leave it unattended at the beginning: for the first few days, a person should review the briefing and give the agent feedback on how effective it was. So before the first briefing goes out, decide which teammate will read it and respond to the agent during those early days.